`fax-inbox`, a skill in the RingCentral plugin for Claude, works in two steps. First it presents the authenticated RingEX Phone user's fax inbox as a clickable list of recent faxes. After the user selects one, the skill reads back that fax's sender and time, along with its cover-page text when that text is available. SMS is excluded from this skill.